A nonprofit drafts grant applications with an assistant on Claude Opus 5.5, and a single application can take weeks of back-and-forth. The developer's stopgap chops the oldest messages off the array, after which the model's earlier reasoning is lost.

Claude Opus 5.5 has preserved thinking: each `thinking` block must match the conversation before it, and client-side truncation is an edit. The Claude API compares the conversation as the client sent it, so its own threshold compaction and context editing never count as edits. They are the first choices for an overlong conversation.

Server-side compaction summarizes older history, and its `instructions` parameter takes your own summarization prompt, for example one that keeps the funder's deadlines and word limits. With custom `instructions`, threshold compaction on Claude Opus 5.5 summarizes without the earlier thinking. Context editing, the other option, clears old tool results or thinking on the server.